**How to upgrade the Zoom Video SDK in an Android app, following the Zoom plugin's advice**

The partner-built Zoom plugin for Claude, found in the GitHub repository anthropics/knowledge-work-plugins, includes an Android versioning and compatibility reference for the Zoom Video SDK. The steps below arrange its advice into an upgrade routine.

1. **Follow the changelog out of the package.** The reference notes that the changelog in the Zoom Video SDK for Android package links to external support portal pages instead of giving detailed notes inside the package. Open those pages when you need the detail of a release.

2. **Expect the API to have shifted.** Methods get added and renamed from one release to another, the reference warns. Check the SDK calls in your app against the version you are moving to.

3. **Pin the version.** Pinning means fixing the SDK dependency at one exact version. The reference's wording is "pin SDK version per release train".

4. **Check the backend as well as the app.** The reference advises that the Android app and the token logic on your backend stay aligned with the same Video SDK release family. An upgrade of the app is the moment to confirm that the two still match.

5. **Revalidate ProGuard/R8 rules.** These are the rules for Android's code-shrinking tools. The reference says to revalidate them whenever you upgrade.

6. **Revalidate permissions.** The same advice covers permissions, and it applies to every upgrade, with no exception stated for small ones.